During tournament weekends, a youth soccer league's assistant attaches the same long substitution-rules passage to request after request. Its developer wants caching settings on that passage and assumes this means turning it back into ordinary prompt text and giving up the references that coaches rely on.

No trade is needed. The passage is a `search_result` block, the Claude Messages API content type that lets Claude cite a developer's documents, and that block accepts an optional `cache_control` object for cache control settings, for example `{"type": "ephemeral"}`. It sits alongside the other optional field, `citations`:

```json
{
  "type": "search_result",
  "source": "kb://league-rules-subs",
  "title": "Substitution Rules",
  "content": [{"type": "text", "text": "Substitutions are allowed at any stoppage..."}],
  "citations": {"enabled": true},
  "cache_control": {"type": "ephemeral"}
}
```

The four required fields, `type`, `source`, `title` and `content`, stay as they were.